**A mod's command gives no reply**

A command that a Claude Code mod adds, such as `/tally`, needs a `command.run` hook to answer it. The command goes unanswered if that hook is missing from the module, if its filter points at another command, or if it returns `next(e)`. The same happens when the hook exists but Claude Code skips it, for instance after the mod passes `focus: false` to `$.ui.open`. In these cases the message is `no command.run hook answered it` or a reply like this:

```
first-mod registered /tally but no answer came back
```